**Which wins when folder and file name disagree**

Suppose `environment_staging.md` sits directly inside `agents/`. The directory outranks the file name, so it's read as an agent, and a top-level `type` field would outrank both. The directories that count are `agents/`, `environments/`, `memory_stores/`, `deployments/`, and `vaults/`. One name prefix never counts: `vault`, because `vault.yml` is what other tools use for secrets files. Vault files (CLI 1.34.0 or later) therefore belong in `vaults/` or carry `type: vault`. This first-match ordering is how `ant apply`, in `ant` CLI 1.30.0 and later, infers the kind of Claude API resource during a directory walk.